If users see **Sign in with Claude Console** the first time they open Claude Desktop on 3P, the third-party inference setup, the app has `inferenceProvider` set to `anthropic` and was given no static key and no credential helper. That prompt is Claude Console sign-in, one of three ways to authenticate to the Claude API. An administrator who prefers one of the other two sets `inferenceAnthropicApiKey` in the managed configuration for a static API key, or `inferenceCredentialHelper` for an executable that obtains a short-lived credential when the app runs.